**I keep seeing "intelligence-optimized" attached to the memory feature in Claude Managed Agents. What does Anthropic mean by that, and what was it tuned for?**

Anthropic uses the phrase for the memory layer built into Claude Managed Agents, which lets agents learn from every session. The company describes this layer as balancing performance with flexibility. As for tuning, Anthropic says memory is optimized against internal benchmarks, and those benchmarks target a particular kind of agent: long-running agents that improve across sessions and share what they have learned with each other. Both the description and the benchmarks are Anthropic's own. The feature was announced as a public beta on the Claude Platform.